**`claude plugin list` for load failures**

In Claude Code, `claude plugin list` shows a plugin that failed to load and displays the error beside it.

```
claude plugin list
```

That output matters because `claude plugin validate`, the command that checks a marketplace file, doesn't catch every failure. A plugin from a marketplace that validated cleanly can still hit an error on loading, and the listing is where that load-time error text appears.